**What do I carry over for agent identity when upgrading on Docker Compose?**

*I'm new to this deployment. A former teammate set up agent identity for self-hosted Claude Managed Agents on Docker Compose, and now I'm doing the upgrade.*

Two things need to reach the new release, at this upgrade and every later one. The first is the `agent-identity` directory, which holds the key that signs agent tokens. Copy it to the new Compose directory with `cp -a`, and put `sudo` in front if root owns the directory. The second is the `volumes:` edit that was made for agent identity: repeat that edit in the new `docker-compose.yml`. Do both while the old release is still running.